After a week of hand-editing API tests and specifications, a backend developer wonders whether the tool he already uses for APIs has a helper that can take over some of the routine work. Postman has one, called Agent Mode. It is Postman's AI-native assistant for automating API workflows, and Claude models power it as the default selection.

According to Anthropic's case study on Postman, Agent Mode understands APIs and can read, write, and reason across collections, tests, specs, and code, so it covers the same materials that he has been editing one at a time. Postman CEO Abhinav Asthana called it "an entirely new way of interfacing with the Postman platform" and said that, given developers' trust of Claude, it was a natural fit for Claude to be "the brains behind this product."